**Q: Can I check that my desktop driver's click works without making a real Claude request?**

Yes. With the Anthropic Python SDK's beta computer toolset, you can build the tool call by hand and skip the API. Create a `BetaToolUseBlock` from `anthropic.types.beta` and pass it to `tool_result()` on your driver, the instance of your `BetaAbstractComputerToolset20260801` subclass (`desktop` below).

```py
from anthropic.types.beta import BetaToolUseBlock

desktop.tool_result(BetaToolUseBlock(
    type="tool_use",
    id="toolu_1",
    toolset_name="computer",
    name="left_click",
    input={"coordinate": [640, 360]},
))
```

The `name` field selects the tool, and `input` carries its arguments. Coordinates for this toolset are in pixels of the full screenshot. A refusal or failure comes back as an `is_error` result.